# Reviewer Briefing: Zoom Cobrowse Token Code

This briefing is for anyone reviewing code that issues JWTs, the signed tokens that authenticate participants in Zoom Cobrowse sessions. The checks come from the Cobrowse SDK authorization reference in the partner-built Zoom plugin, published in Anthropic's knowledge-work-plugins GitHub repository.

**Security checks.** The plugin lists three rules. First, tokens are generated server-side only, so a reviewer should confirm where the signing code runs. Second, the SDK Secret, the credential that signs the token, is never exposed in client code. Third, expiration times should be reasonable, which directs attention to the value assigned to the `exp` claim.

**Claim name checks.** A claim is a named field in the token's payload, and the plugin describes Cobrowse token validation as strict about those names. The exact names are `user_id`, `app_key`, `role_type`, `user_name`, `iat` and `exp`. One substitution gets an explicit warning: the claim is `user_id`, not `user_identity`.

Extra fields need scrutiny too. Unrecognized custom claims should be avoided unless Zoom's docs explicitly support them for the SDK version in use. If a pull request adds a seventh claim, the reviewer can ask the author which Zoom documentation supports it for that version.

**Handling a failure report.** When a tester reports `Invalid token`, code `124`, the plugin's instruction is to validate claim names before anything else. The six names above serve as the list to compare against.

For further detail, the plugin points to Zoom's authorization docs at https://developers.zoom.us/docs/cobrowse-sdk/authorize/.